**What's the Gap Check in doc-coauthoring?**

It is a question Claude asks just before writing a section. The doc-coauthoring skill in Anthropic's anthropics/skills GitHub repository takes each document section through six steps in Stage 2, Refinement & Structure, and Gap Check is Step 4. It comes after Curation, where the user chooses which brainstormed points to keep, remove or combine, and before Drafting, where Claude writes the section's text. At this point the skill tells Claude to look at what the user selected and, based on that selection, ask whether anything important is missing for the section.